On Monday morning, the head of talent at a software startup has two jobs waiting. An engineering manager has just sent him a finished job description and wants the search started, and he also wants to know how his team's projects and outreach in Juicebox are going.

According to the Juicebox listing in the Claude marketplace, both jobs can be done from Claude once Juicebox is connected to it. The listing says the connection lets users explore their sourcing insights and put Juicebox Agents to work finding candidates. For the status question, he can ask about usage, projects and outreach. For the new role, he can launch a Juicebox agent straight from the job description the manager sent. The connection starts from the "Add to Claude" button on the Juicebox plugin page at claude.com/marketplace/plugins/juicebox.